**Temporary timer on one slow call: does it disturb the logger?**

*Debugging a single slow request in the Anthropic Python SDK. My client already logs everything. If I attach a timing middleware to this call only, when does it run?*

```python
client = Anthropic(middleware=[logging_middleware])

message = client.with_middleware(timing_middleware).messages.create(
    model="claude-opus-5-6",
    max_tokens=1024,
    messages=[{"role": "user", "content": "Hello, Claude"}],
)
```

The timer runs inside the logger, and the client itself is unchanged. Middleware added for one request is placed after the client's middleware, so the client's middleware wraps it. The sequence is the logger's "before" code, the timer's "before" code, the timer's "after" code, then the logger's "after" code.

Every Anthropic SDK except C# places per-request middleware this way. In C#, you set a whole new list of handlers for the request. In Python, `with_middleware()` returns a copy that shares the client's HTTP client, so don't close the copy.